The skill-creator skill, in Anthropic's claude-plugins-official GitHub repository, closes its SKILL.md by asking Claude to add the steps of its core loop (drafting, testing, evaluating, repeating and packaging a skill) to its TodoList, if it has one, so that none are forgotten. For Cowork the request is more specific. There the TodoList should include the item "Create evals JSON and run `eval-viewer/generate_review.py` so human can review test cases" to make sure that step happens.